Organization access is one of two things behind the Claude API's `400` error for beta headers. Betas are experimental features requested by name in the `anthropic-beta` header or the SDK's `betas` parameter. When your organization doesn't have access to the beta that a request names, the API returns `400` with error type `invalid_request_error`. An invalid beta name produces the same response, so the error can mean either a wrong name or missing access.